**Q: We've got a coding agent on Claude Opus 5.5 at `high`, and a teammate wants to push it to `xhigh` for everything. What would that actually buy us?**

In Anthropic's measurement it bought a small score gain at a large increase in cost. On Anthropic's subset of SWE-bench Pro, a software engineering benchmark, Claude Opus 5.5 at `xhigh` effort scored about 1.4 points higher than at `high` and cost 2.5 times as much. Effort is the request setting that exchanges cost for intelligence.

The `xhigh` figure comes from one run, while the `high` figure averages two. Both used a 16,384-token cap per turn, which cut off 2 `xhigh` attempts and none at `high`. Test `xhigh` on a sample of your own tasks to see whether the gain justifies the cost.